AI programs lack a structured record of how a team's work actually gets done: that is the gap named in one Claude marketplace listing, which offers to fill it securely. The record it describes is built from real work rather than from documentation. The listing making this claim is the one for Scribe MCP, which connects Scribe to Claude.